**An uploaded file is missing from the list output**

A file that doesn't appear in the result of `client.files.list()` in the Claude Python SDK may simply be on a later page, because that call returns the first page of Files API results. SDK users can continue with the auto-pagination helpers that the SDK provides. Anyone calling the list endpoint directly continues by copying a cursor from the response into the next request: the value is read from `next_page` and sent as `page`.